# Worked example: a Shopify month in the close

Shopify settlement reconciliation is a first-class leg of the month-end close in the month-end-prep skill of Anthropic's Small Business plugin. The skill also calls it a common source of unexplained gaps. An order, its payout, and its fees all land on different dates and in different amounts, so gross order value will never tie to a net payout. That difference is not an error.

The skill has Claude pull three things separately:

1. **Orders**, gross, by date.
2. **Payouts**, net, by settlement date.
3. **Fees and refunds**, the difference between the two.

Its sample result reads:

```
Shopify: USD 38,400 in orders, USD 36,910 paid out, USD 1,490 in fees and refunds.
Payouts tie to the bank. Fees are coded to merchant fees.
```

Subtracting USD 36,910 from USD 38,400 gives USD 1,490, which is exactly the fees and refunds. Two reconciliations follow from these figures. The USD 36,910 in payouts is checked against the bank, and the USD 38,400 in orders is checked against revenue. Conflating the two produces a phantom discrepancy every month.

Suppose the payout read had failed because the connector's scopes exclude Shopify Payments. The orders-to-revenue leg would still run. For the payout-to-bank leg there would be two possible outcomes: it could use a payout report that the owner exports from Shopify, or it could be listed as not reconciled this month. The skill tells Claude to say which of the two happened.